The `tool_removal` block withdraws a tool mid-conversation on the Claude API without touching the `tools` array. It is sent in an appended `role: "system"` message under beta `mid-conversation-tool-changes-2026-07-01`. The tool's definition stays in place, which matters on models with preserved thinking, such as Claude Fable 5.2, where thinking signatures record the tool set and deleting an entry would be an edit. If the model calls the withdrawn tool anyway, the application returns an ordinary "not available" error.